When recurring agent runs on a self-hosted Claude Managed Agents server silently stop after a team swaps the built-in roles for its own authorization service, the swap is the cause. A server configured that way doesn't offer scheduled deployments (agents run at set times), and the existing ones cease with no alert. Recurring work can still happen if a scheduler such as cron starts every session.